**Design note: using the Benchling integration in Claude above the bench**

This note describes how an R&D organization can apply the Benchling integration, which connects Claude to Benchling R&D platform data, to work that spans studies and programs.

**Program reporting.** Program leads need a clear view of progress and next steps. The integration suits them because it supports automatically generated reports that combine Benchling study results with external context or public data. When the question turns to the next step itself, a recommendation prompt pairs internal results with outside guidance:

> Based on our last three in vivo results in Benchling and recent FDA guidance, what should we test next?

**Portfolio review.** R&D leaders and executives look across programs rather than within one. They use the integration for portfolio-level insights, spotting trends across programs and benchmarking against public industry data. A portfolio prompt states both the scope and the comparison:

> Aggregate results from our top five Benchling programs and highlight which ones are showing the strongest early efficacy signals compared with industry benchmarks.

**Data stewardship.** Computational biologists and informatics teams have a different use for the same connector. They can ask Claude governance questions and assemble curated datasets from Benchling, either for deeper analysis or to share across teams.

**Matching need to request.** A lead who must decide on a follow-up study asks for a recommendation. An executive comparing programs asks for portfolio insights. An informatics group preparing material for analysis asks for a curated dataset. All three reach Benchling data through the one integration in Claude.